To spot declined requests, a market-research firm's survey summarizer searches Claude's reply text for phrases such as "I can't help." The check lives only in the code path for single live calls, and the firm has since added bulk jobs and a long-running agent.

Phrase matching is the wrong foundation here, because a refusal from the Claude API has defined fields that code can be written against. Anthropic documents those fields, along with when a refusal arrives. The check's location is also too narrow. Refusals can show up in batches, in threads, in compaction and in Managed Agents, and how a refusal appears in each of these is documented. The firm should list which of the four it uses and handle refusals in each, reading the refusal's fields instead of guessing from wording.